A mobile team lead at a furniture retailer notices that each engineer investigates support-chat bugs in a different order. He wants one sequence that everybody follows for the iOS app.

The Contact Center iOS 5-Minute Preflight Runbook supplies such a sequence. It belongs to the partner-built Zoom plugin for Claude in the anthropics/knowledge-work-plugins repository and is meant for use before deep debugging of a Zoom Contact Center integration. Its numbered steps run as follows:

1. Confirm the integration surface.
2. Confirm required credentials.
3. Confirm lifecycle order.
4. Confirm event/state handling.
5. Confirm cleanup and upgrade posture.
6. Run quick probes.
7. Apply the fast decision tree.
8. Consult the source checkpoints.

The five confirmations come first, the probes then test behavior, and the decision tree maps symptoms to likely causes. The source checkpoints list the official Zoom docs and the raw docs paths.